**Which key needs no separate shutdown at offboarding?**

For one key type on Claude Platform, removing the user from the organization is enough to make the key stop working, wherever it was in use. That type is the personal key, which is tied to its user's membership. The same can't be said of service account keys or ordinary workspace API keys, both of which keep working after the removal.